**A tool fails halfway through**

An MCP tool called by a self-hosted Claude Managed Agents deployment has begun its work and then hits a failure. Answering `401` or `403` now is a mistake, since the deployment can resend the request and cause a second run. Those statuses are for the check made before acting, when the server verifies or introspects issuer, expiry, scope, and audience: `401` if the token is absent or invalid, `403` if a scope is lacking. Past that point, the failure goes back as a tool error.